Two hours into an outage, an incident commander wants the same graph she saw earlier, extended to the current minute, to see how things stand. Rebuilding it from nothing would be slow.

The charts reference of claude-tag-oncall, Anthropic's plugin of oncall skills for @Claude Tag in the anthropics/claude-tag-plugins repository, plans for this request. Among its rules for every chart, it tells Claude to save the data tables and the render script beside the PNG. The render script is the plotting code that drew the image, written with a library such as matplotlib. A scratch directory is fine for these files.

The stated reason is cost later on: with the tables and script kept next to the image, a "re-render to now" later in the incident is cheap. The commander's updated graph can start from files that already exist.